For weeks, an operations engineer named Rafael has run a Model Context Protocol (MCP) server on his laptop, with the client starting it as a subprocess and exchanging JSON messages through standard input and output. Now his manager wants the server on a central machine while the clients stay on employees' computers.

What Rafael has been using is the stdio transport, a transport being the channel that carries MCP messages. It is well suited to development and testing, but it only works when client and server run on the same machine. A production deployment that places them on different machines needs another transport, and those options come with their own trade-offs. With HTTP, for instance, the server cannot always initiate requests to the client. Rafael can keep stdio for local development and testing while he evaluates a different transport for the central deployment.